# How to Give a Managed Agent Access to an MCP Server in Python

Follow these steps to let a Claude Managed Agents agent use tools from an MCP (Model Context Protocol) server. The calls are in the Python SDK's `client.beta` namespace.

**1. Declare the server.** In `client.beta.agents.create`, add an `mcp_servers` entry with a `type`, a `name` and a `url`. Leave authentication out, since MCP credentials belong in a vault.

**2. Add its toolset.** Put an `mcp_toolset` entry in `tools`, with `mcp_server_name` equal to the `name` from step 1.

**3. Configure the built-in toolset.** The `agent_toolset_20260401` entry can share the same list. Its `default_config` sets defaults, and `configs` holds per-tool settings, used here to switch off both web tools.

```python
agent = client.beta.agents.create(
    name="MCP Agent",
    model="claude-opus-5-6",
    mcp_servers=[
        {"type": "url", "name": "my-tools", "url": "https://my-mcp-server.example.com/sse"},
    ],
    tools=[
        {
            "type": "agent_toolset_20260401",
            "default_config": {"enabled": True, "permission_policy": {"type": "auto"}},
            "configs": [
                {"name": "web_fetch", "enabled": False},
                {"name": "web_search", "enabled": False},
            ],
        },
        {"type": "mcp_toolset", "mcp_server_name": "my-tools"},
    ],
)
```

Run this once during setup and store `agent.id`.

**4. Attach credentials to the session.** Pass `vault_ids` when creating the session. It accepts one or more vaults, each holding credentials for the agent's MCP server URLs. Here `vault` and `environment` were created earlier.

```python
session = client.beta.sessions.create(
    agent=agent.id,
    environment_id=environment.id,
    async_tools={"type": "enabled"},
    vault_ids=[vault.id],
)
```

**5. Handle approvals.** With the `auto` permission policy, a call can pause until you approve it. If nobody is watching the run, answer `deny`. Never answer `allow` to every paused call.